For Claude Cowork to keep adding entries to one running decision log, such as decision-log.md, it has to be able to reach the place where that file lives. Access to the folder is granted in the Claude desktop app. Once that is done, every thread or email chain Claude summarizes becomes a new entry in the same log. The folder suggested for this purpose in the thread-to-decision workflow is named Decisions/.